Going through every result of a paginated Claude API list doesn't require page-handling code in the Anthropic C# SDK. A single `await foreach` loop can cover all the pages, because the SDK requests further ones when the loop needs them:

```csharp
var page = await client.Messages.Batches.List(parameters);
await foreach (var item in page.Paginate())
{
    Console.WriteLine(item);
}
```

The code lists message batches with an `AnthropicClient` and the list request's `parameters`. The `IAsyncEnumerable` that drives the loop comes from the page's `Paginate()` method.